**IP blocking and Anthropic's bots**

Blocking the IP addresses that Anthropic's bots operate from is not a dependable way to opt out of crawling. It may not work correctly or persistently guarantee an opt-out, because it impedes Anthropic's ability to read the site's robots.txt file. Opting out of crawling by ClaudeBot, Claude-User or Claude-SearchBot requires modifying robots.txt, for example:

```
User-agent: ClaudeBot
Disallow: /
```